Suggestions such as "Consider testing a new ad channel," "Review your pricing" and "Think about a referral program" are generic when no number in the report prompts them, and an owner who gets three of them every time stops paying attention. On a steady month the better reply says nothing is urgent and flags a single item the data supports. Anthropic's growth-pulse skill, part of the small-business plugin, gives Claude this guidance to protect the credibility of its recommendations.